For all spreadsheet operations, the dcf-model skill in Anthropic's anthropics/financial-services repository relies on a second skill named `xlsx`. The `xlsx` skill supplies standardized rules for constructing formulas, number formatting conventions, automated formula recalculation through its `recalc.py` script, and error checking and validation. Every Excel file that dcf-model produces for a discounted cash flow (DCF) valuation must follow the `xlsx` skill's requirements, which include zero formula errors and proper recalculation.